Razor-thin margins, rising customer experience expectations driven by Amazon and digital-native brands, and customers "demanding instant gratification with personalized service" are the three pressures that Anthropic says weigh on retail leaders. Anthropic describes the pressure as intense. This account of the retail situation introduces a guide on adopting AI in the sector, The Enterprise AI Transformation Guide for Retail.